The MeetGeek MCP Server, listed in the Claude marketplace, is built on top of the official MeetGeek API. Through a structured API interface, it gives programmatic access to the meeting intelligence capabilities of MeetGeek.ai, an AI-powered assistant that records, transcribes and analyzes meetings. Programmatic access means that software can reach these capabilities, which its listing calls "meeting intelligence."